Sam, a freelance developer, has two Claude API jobs that both involve long text. One summarizes each podcast transcript a single time. The other answers a steady stream of listener questions about one show's episode guide. He wonders whether paying to store the long text is worthwhile for either.

Prompt caching pays off when the prefix (the request's opening text through the block marked `cache_control`) meets the model's minimum length and is read again within five minutes. A cache write costs 25% more than normal input, and a read costs far less: 10% of the normal price on most models and less on some newer ones. Even one read is enough to save money, and every further read saves more.

The episode guide qualifies. The transcripts don't, because a prefix sent only once pays extra for the write and saves nothing.